**Q: A colleague says you should never give Claude step-by-step instructions anymore, only goals. True?**

That overstates it. According to the Claude Academy course AI Fluency for Scientists (beta), neither giving Claude steps nor giving it an outcome is always better.

Give Claude steps when the method matters. A protocol that must be the same every time is the typical case, because Claude given steps does the job the way you would.

Give Claude the outcome when two things hold: you can say what success looks like, and you are open to a better method. Choosing 15 genes for an expensive screen fits, if you can state that success means the genes turn out to matter and some are new to the field.